Daily report files keep arriving under `inventory/` in the Amazon S3 bucket of a theater company, which stores data there for a rehearsal-planning assistant on Claude Platform. Its admin asks the vendor whether the role that checks the setup can open those reports.

Under the Enterprise Frontier Safeguards (EFS) Terraform setup file, that is the verify role, and it can open only two kinds of file there. `ListInventoryReports` lets it list (`s3:ListBucket`) `inventory/*` and `safeguards-data/inventory/*`. `ReadInventoryManifests` limits `s3:GetObject` to `manifest.json` and `manifest.checksum` files under those two prefixes. Both statements are marked as calls Anthropic did not make when the file was written.

The verify policy grants no object access under `slab/`, `media/`, `transcripts/` or the review prefixes. The admin can read it in the review-only copy; the company runs only the file from the **Connect storage** dialog box.